When one call needs an extra request interceptor on top of those the Anthropic SDK client already has, the extra one ends up innermost. The client's interceptors, called middleware, run their "before" code earlier than the addition and their "after" code later. This follows from where the SDK places middleware added for one request: behind the client's own, with earlier entries wrapping later ones. Python does this through `client.with_middleware(...)`, which returns a copy of the client. The C# SDK is the only one that doesn't follow this placement rule.